**Q: I'm new to Claude Projects. I use a plugin every day in Claude Code on my desktop, and I'd love the project's cloud threads to have it too. Where do I switch that on?**

Go to claude.ai/customize/plugins and enable the plugin for your claude.ai account. The cloud threads that Claude starts will then load it. A cloud thread is the cloud session Claude opens for a task you hand to the project.

This step matters because a plugin installed only on your machine isn't available to cloud threads. A thread that Claude runs on your computer through Remote Control uses that local install. Projects are in public beta on Pro, Max, Ultra, Team, and Enterprise plans.